**Q: I just finished defining a prompt on my MCP server. How do I try it out?**

Use the MCP Inspector. A Model Context Protocol (MCP) prompt is a pre-written instruction template that your server defines, and once you've defined one you can test it in the Inspector:

1. Open the MCP Inspector.
2. Navigate to the Prompts tab.
3. Select the prompt you want to test.
4. Provide the required parameters.

For a prompt named `format` that takes a `doc_id` parameter, you would select `format` and enter a value such as `outlook.pdf`. The Inspector then shows the generated messages that would be sent to Claude.